**Reading a multi-part tag filter**

*Inherited this Usage and Cost Analytics API query. What does it actually select?*

```
tags[claude_project][team][]=search
tags[claude_project][team][]=ads
tags[claude_project][cost_code][]=
```

It returns usage whose `team` tag is `search` or `ads` and that also has no value for `cost_code`. Values listed under one key are alternatives (OR), and separate keys must all be satisfied (AND). The last line is an empty entry, which selects usage lacking a value for that tag; with the SDK or the `ant` CLI, you'd pass an empty string.

If you extend the filter, a request allows 20 tag values in total, and more returns a `400` error. These keys and values can appear in request logs because they're in the URL. Project tag filtering is in beta (header `analytics-usage-cost-2026-08-24`).